**Q: I registered our own encryption key for Claude Platform on AWS and want to check it before using it. I can't find a validate call. What am I missing?**

Nothing is missing from your setup. Claude Platform on AWS supports the external-key endpoints for CMEK (customer-managed encryption keys), but it has no validate endpoint among them. Validation happens at the moment you attach the key to a workspace, so your automation should go from registering to attaching, with no separate check in between. API requests for this go through Amazon's gateway, signed with your AWS credentials. If you would rather not script it, the Claude Console also lets you register keys and attach them.